**Q: When Claude calls an API through AnythingMCP, I assume it goes out under some shared AnythingMCP account. Correct?**

That isn't how AnythingMCP describes it. According to its listing in the Claude marketplace, every call runs with the API keys or OAuth tokens that you configured, and it runs inside your own workspace. The listing sums this up as "Your credentials stay yours." It also states that there is a per-tool audit log. A request to Etsy or weclapp made through AnythingMCP's tools, for example, therefore uses the credentials that you set up for that system.